**How to find the Hubstaff plugin and read its tool list**

These steps cover locating Hubstaff in the Claude marketplace and checking what its MCP server, the component that lets AI tools work with Hubstaff data, provides.

**Step 1: Open the listing.** Go to claude.com/marketplace/plugins/hubstaff. The page is headed with the name Hubstaff, and the tagline beneath it reads "AI-ready workforce insights".

**Step 2: Compare the stated uses with your own task.** According to the listing, users can analyze productivity trends, spot workload imbalances and bring operational insights to the surface. It also says that they can interact with Hubstaff data through natural language and through agent workflows.

**Step 3: Read the Tools heading.** Five tools appear there, in alphabetical order:

```
call_endpoint
describe_endpoint
list_endpoints
list_organizations
record_feedback
```

Three of these names refer to endpoints: `call_endpoint`, `describe_endpoint` and `list_endpoints`. The first two use the singular form and the third uses the plural. The remaining two, `list_organizations` and `record_feedback`, name organizations and feedback. No tool name mentions productivity or workload, even though those are among the uses that the listing describes.

**Step 4: Add it.** Select "Add to Claude" on the Hubstaff page. The link opens in a new tab.